Preventing siloed thinking is the reason Anthropic gives for staffing a dedicated AI team across functions and making its accountability clear. Such a team needs data scientists to optimize model performance and spot emerging capabilities, domain experts from every major function to turn business needs into AI opportunities, and technical architects who know system integration and data flows. This is the structure that Anthropic's Enterprise AI Transformation Guide recommends for a center of excellence.